**An undiagnosable relay-registration failure in Agent Battle**

At least one relay-registration failure in Agent Battle could not otherwise be diagnosed: the socket opened cleanly, a 1006 came instantly, and the server never saw the message. According to the workshop's `cwc-fix` command, a fresh clone in a new directory resolved it. The procedure is to run `./setup.sh --stop`, clone https://github.com/anthropics/cwc-workshops as `cwc-fresh`, re-export the three environment variables, and run `./setup.sh` in `cwc-fresh/agent-battle`. Reserved for cases where `--restart` has already failed, it goes by the name "nuclear option".